# Notebook or Promptfoo: choosing how to evaluate a Claude RAG system

Prompt performance should be measured empirically. The July 2024 Claude Cookbook guide on retrieval augmented generation (RAG), where Claude answers from retrieved documents, makes that point and demonstrates two ways to do the measuring.

**Start in a Jupyter Notebook when you are beginning.** The guide calls a notebook a great way to start prompt engineering, and it evaluates its own three pipelines that way. Plan for the cost of a full run. With Claude 3 Haiku generating and Claude 3.5 Sonnet judging, the 100-question end-to-end evaluation of the most advanced pipeline (summary indexing plus re-ranking) took about ten and a half minutes, or about 6.3 seconds for each question. Your usage tier determines whether full evaluations run into rate limits, and the end-to-end eval can be left out when tokens are scarce.

**Move to tooling that scales when datasets get larger and prompts multiply.** The guide's choice is Promptfoo, an open source LLM evaluation toolkit. It makes automated test suites easy to build, and those suites compare three kinds of thing against one another:

- different models
- hyperparameter choices
- prompts

The Promptfoo materials are in the guide's `./evaluation` directory.

**Use Promptfoo when the question is which model to pick.** The guide's recorded Promptfoo end-to-end run answered that question for two models. Claude 3.5 Sonnet, labeled "3.5 Sonnet: T-0.0", averaged 85.00% and ranked best. Claude 3 Haiku, labeled "Haiku: T-0.0", averaged 78.00% and ranked worst. Those scores describe that recorded run only, so rerun the suite with the models you are considering.